**Do Agent Skills written by our own staff need the review checklist?**

*I thought vetting was for third-party Skills, and that for in-house ones a glance at `SKILL.md` would do. Am I wrong?*

On both counts, yes. The enterprise review checklist for Agent Skills should be completed before deploying any Skill, whether it came from a third party or from an internal contributor.

Its first step is to read everything in the Skill directory, and `SKILL.md` is only one part of that. You also review all the markdown files that the Skill references, plus any scripts or resources bundled with it. The remaining steps check script behavior, adversarial instructions, network calls, hardcoded credentials, tools and commands, redirect destinations and data exfiltration patterns.